A data engineer named Tomás is designing a warehouse table for measurements that official-marketplace plugins report from inside Claude Code. He needs to know which columns are fixed, how many extra ones may turn up, and what types to give them.

The OpenTelemetry event he is loading, `claude_code.hook_plugin_metrics`, has a bounded shape. `plugin_id` identifies the plugin in `<name>@<marketplace>` form, and `hook_event` is the hook event type that emitted the metrics. After those come up to 20 metric keys chosen by the plugin. Every key name matches this pattern:

```
^[a-z][a-z0-9_]{0,39}$
```

A name therefore starts with a lowercase letter, continues with lowercase letters, digits, or underscores, and runs to at most 40 characters. Each value is a Boolean or a number. Tomás can make `plugin_id` and `hook_event` fixed columns and keep the plugin's keys in a flexible field that accepts those two types.